Failed checks listed under **Safety Case and Transcript storage** are yours to fix when the refused Amazon S3 bucket's roles don't have fixed names (a fixed name looks like `anthropic-efs-ingest`). Repair what they list, then save the Enterprise Frontier Safeguards (beta) workspace again. Three outcomes go to your Anthropic account team instead: the only failed check starts with "Another organization's External Storage", the message says the bucket can't store Cases and transcripts, or it says storage can't be attached for transcripts yet.